Before repairing code that invalidates Claude API `thinking` blocks, two questions need answers. Is this integration affected at all, and where does it edit the prefix (the `system` prompt, `tools`, and earlier messages)? The first is settled by a check plus three test requests that confirm the API reports an edit made on purpose. The second is answered by capturing a few of your multi-turn sessions, diffing each request against the next, and listing every edit location. Claude Code's `claude-api` skill calls these the Scope and Find steps of `/claude-api preserved-thinking-migration`.